**Where an extra eval dashboard goes, and what to call it**

Suppose a user running a hillclimb (round-by-round improvement against an eval set) with the `claude-api` skill asks for a view that the standard report lacks. The default answer is a single static HTML file that carries everything it needs, saved in the flow directory, which holds that flow's run data, next to its generating script. If an inputs review comes first and the directory does not exist yet, create it. Any name works except one: `report.html` belongs to the report builder's output, which remains the deliverable.